Which rule, which organization, which service account, which workspace, and where is the JWT stored? A workflow job on GitHub Actions answers these five questions in its `env` block so that it can authenticate to the Claude API with Workload Identity Federation. A federation rule that spans more than one workspace makes the workspace answer mandatory.

```yaml
jobs:
  call-claude:
    runs-on: ubuntu-latest
    env:
      ANTHROPIC_FEDERATION_RULE_ID: fdrl_...   # which rule
      ANTHROPIC_ORGANIZATION_ID: 00000000-0000-0000-0000-000000000000   # UUID
      ANTHROPIC_SERVICE_ACCOUNT_ID: svac_...   # which service account
      ANTHROPIC_WORKSPACE_ID: wrkspc_...       # needed for multi-workspace rules
      ANTHROPIC_IDENTITY_TOKEN_FILE: /tmp/gha-jwt   # where the JWT is written
```